Yuta Hayashi's session at Code w/ Claude 2026 Tokyo, "How to integrate Claude into your daily life," had two stated themes. According to the session description, the talk addressed how far the process of product development can be automated using Claude. The description also promised practical insights for getting past the anxiety caused by the overflow of information in the AI era and for putting that information to use in the product one is working on.